**Q: Every morning I click through several lists in Zoho Books trying to work out what to chase first. Could Claude just tell me what needs doing today?**

Yes. The Zoho Books plugin for Claude has a feature for this, which its Claude marketplace listing calls "See what needs your attention today". With Zoho Books connected, ask Claude for a quick rundown, and it covers three things: overdue invoices, open quotes and pending orders. According to the listing, the items come ranked by what matters most.